# The Claude Files API in the Anthropic Ruby SDK

The Claude Files API lets an application upload a file once, receive an identifier for it, and then point to that identifier from message requests. In the Anthropic Ruby SDK the feature lives under `client.files`. It has left beta, so calls through `client.files` carry no beta header at all.

## Version requirement

The non-beta interface is available from SDK version 1.64.0 onward. A project locked to an earlier release of the Ruby SDK has to be upgraded before it can use `client.files` in this header-free form.

## The retired header

During the beta period, the Files API was enabled with the header value `files-api-2025-04-14`. That value still turns up in older Ruby codebases. It is not required any more, and code that sends it can be moved over to `client.files` with the header removed.

## The methods

Five methods make up the interface:

| Method | Purpose |
|---|---|
| `upload` | Sends a file to the Files API and returns an object whose `id` identifies it |
| `download` | Fetches a file that Claude generated |
| `list` | Lists files |
| `retrieve_metadata` | Returns a file's metadata |
| `delete` | Removes a file |

Results from `list` arrive in pages. The Ruby SDK supports `auto_paging_each` on that result, which walks through the listed files across page boundaries so that the caller does not have to fetch each page by hand:

```ruby
client.files.list.auto_paging_each do |file|
  puts file.id
end
```